For a weekly report, the product manager of a veterinary study app asks engineering to explain why Claude declines some questions. The engineer has been maintaining a spreadsheet of hunches, built from reading declined prompts one at a time.

Claude Platform offers a firmer basis. A refusal, meaning a request that the model declined, has a refusal category, and Anthropic's "Refusal categories" reference explains three things about each value of it:

- what the value covers;
- which models return it;
- how to handle it.

The spreadsheet can become a table keyed on category value, with those three columns filled in from the reference. The column on models matters if the app calls more than one, such as `claude-sonnet-5-5` and `claude-haiku-5-5`, since the engineer can check each value against each model. The fields of the refusal itself are described in a separate reference, "Refusal responses".